**Three kinds of key owner in a `limited` sandbox**

When code in a `limited` cloud sandbox of Claude Managed Agents (beta) calls the Claude API, the owner of the key determines which cleanup removes it. The *session's organization* is the one that runs the session. A *trusted organization* is one that an admin has added to the session organization's list, which holds up to 20 and isn't available to every organization. Any remaining owner is *another organization*.

| Key owner | Removed by the migration steps? | Can remain after the final check passes? | Removed by |
| --- | --- | --- | --- |
| Another organization | Yes | No | The migration |
| Trusted organization | No | Yes | A separate follow-up job |
| Session's organization | No | Yes | A separate follow-up job |

The first row is the migration's work, which is due before December 14, 2026. Until that date, the Claude API accepts many of the calls that fail from limited sandboxes. The other two rows explain why a full cleanup needs a second job and why a successful final check says nothing about them.

The middle row is the easiest to misread. Trusting an organization lets its API keys and access tokens work in your sandboxes as your own do, with two exceptions. Calls that fail with a key from any organization must still move, and so must calls that trigger a Claude Code routine in another organization, since a routine token from a trusted organization still counts as another organization's key. Apart from those exceptions, a trusted organization's keys are treated like your own: their remaining calls leave the sandbox in the follow-up job, and the keys are removed.